**I'm thinking of adding the Light connector to Claude. Am I right that Claude would then be able to see all of my company's Light finance data, whatever my own access is?**

No. Light, the finance platform for company spend, bills, cards and accounting, says in its Claude marketplace listing that the connector lets Claude work with your Light data "on your behalf, scoped to your account and your permissions." The boundary is therefore your own Light account and the permissions attached to it. When you ask Claude to search bills, look up card transactions or draft an expense through the Light connector, it acts for you and stays within that scope.